**Harmless console errors in a Zoom Video SDK web app**

Some CORS (cross-origin resource sharing) errors in the browser console of a Zoom Video SDK web app can be left alone. They arise when the `Cross-Origin-Opener-Policy` and `Cross-Origin-Embedder-Policy` headers (COOP/COEP) block Zoom's telemetry requests. Because only telemetry is involved, the Zoom plugin's troubleshooting guide says SDK functionality is unaffected and recommends ignoring them. The errors in question are the ones directed at `log-external-gateway.zoom.us`.